Three, five, six, eight and ten are the sizes of the model lists for switching Claude's effort level mid-conversation. The smallest, three, belongs to Amazon Bedrock. Microsoft Foundry (hosted on Azure) has five, Amazon Bedrock (`bedrock-runtime`) has six, and Claude Platform on AWS has eight. The full ten are found on the Claude API, Claude Models on Google Cloud and Microsoft Foundry (hosted on Anthropic). These figures describe per-message effort, which is in beta for the Messages API on all of those platforms.